Presien, a physical AI company serving construction and mining, changed three safety routines by working with Claude, according to Anthropic's case study. Safety managers stopped spending hours a day reviewing video and began each day with an AI-generated risk briefing. Compliance monitoring went from periodic manual checks to continuous, policy-aware analysis. Supervisor briefings were generated from real incidents observed hours earlier, replacing generic templates.